**Q: My agent already scans its own skills folder and `.agents/skills/`. Users say some of their existing Agent Skills still don't show up. Where else do implementations look?**

A likely candidate is `.claude/skills/`. Many existing skills are installed there, so some Agent Skills implementations also scan it for pragmatic compatibility, at both the project level and the user level.

Three other kinds of additional location are in use. One is ancestor directories up to the git root, which is useful for monorepos. Another is XDG config directories. The third is user-configured paths. All of these are extras on top of the client-specific directory and the `.agents/skills/` convention, and the Agent Skills specification itself doesn't mandate where skill directories live.